Kwame is adding a settings screen to a research tool. It should show whether a customer has supplied their own Cloud Storage buckets for Claude on Google Cloud's Agent Platform, and for which regions.

The `storage` field of the Claude API's Google-managed data controls holds this. It is the customer-owned storage control: the end customer's Cloud Storage bucket set for each region. With `type: "disabled"` it is off and has no buckets. With `type: "enabled"` it has a bucket for at least one region, plus two maps keyed by region code. `buckets` lists the configured buckets and leaves out regions with none. `status` gives each region's status and may lack a region that his organization is not offered.

Kwame's screen treats absent entries as normal. The data comes from `GET /v1/user_profiles/{user_profile_id}/providers/google/data_controls`, which is in beta and requires `anthropic-beta: google-managed-data-controls-2026-09-01`.